**Docker Compose deployment of MCP tunnels**

The Docker Compose deployment of MCP tunnels for Claude Platform (research preview) installs the tunnel stack as hardened containers on one host, such as a VM. For availability, the same configuration can be replicated across multiple hosts. Anthropic offers it as one reference approach, and the operator is responsible for adapting it so that it meets their organization's security requirements.